The job-post-builder skill in Anthropic's Small Business plugin writes its DocuSign step as a browser UI flow and does not use the DocuSign API. By the skill's account, the API takes no file uploads, only account templates or URLs it can fetch without credentials. An offer letter names a person and states their pay, so the skill rules out hosting it at a publicly reachable address to satisfy the connector. In the browser, the file is uploaded from the user's own logged-in session and nothing is ever published.